`handle_item` skips non-session work items without help from its caller, which keeps the drain loop for a Claude Managed Agents self-hosted environment short. In Python, the loop body can be just the handler call, with no condition on `work.data.type` around it:

```python
await client.beta.environments.work.worker(workdir="/workspace").handle_item(
    work_id=work.id,
    environment_id=environment_id,
    session_id=work.data.id,
    environment_key=environment_key,
    work_secret=work.secret,
)
```

Every `work` item that the poller claims can be sent here directly. Items that are not sessions are ignored and force-stopped by the handler.